# Code review: two MCP tool definitions after SEP-2106

A pull request adds two tools to a Model Context Protocol (MCP) server, both modelled on the examples in proposal SEP-2106 (created 2026-01-06, Final).

**Comment 1: "Shouldn't `list_users` return an object? I remember `structuredContent` being 'returned as a JSON object'."**

SEP-2106 called for the tools specification to drop that phrase, to state that any JSON value conforming to `outputSchema` is allowed, and to gain examples of array responses. This output schema is valid:

```json
"outputSchema": {
  "type": "array",
  "items": {
    "type": "object",
    "properties": {
      "id": { "type": "string" },
      "name": { "type": "string" },
      "email": { "type": "string", "format": "email" }
    },
    "required": ["id", "name"]
  }
}
```

The input side stays `"type": "object"`, with `"limit": { "type": "integer", "minimum": 1, "maximum": 100 }` as its property.

**Comment 2: "The response has no wrapper."**

None is needed. The result pairs a `content` array holding a `{ "type": "text", "text": ... }` block with a bare array:

```json
"structuredContent": [
  { "id": "u1", "name": "Alice", "email": "alice@example.com" },
  { "id": "u2", "name": "Bob", "email": "bob@example.com" }
]
```

Before merging, confirm that a `TextContent` block contains the serialized JSON. Servers that use array or primitive `structuredContent` MUST emit one, since pre-SEP clients may reject non-object values.

**Comment 3: "Can `find_resource` drop the top-level type now that it uses `oneOf`?"**

No. An `inputSchema` still requires `"type": "object"`, and the composition sits beside it so that the tool accepts either an ID or a name:

```json
"inputSchema": {
  "type": "object",
  "oneOf": [
    { "properties": { "id": { "type": "string", "format": "uuid" } }, "required": ["id"] },
    { "properties": { "name": { "type": "string", "minLength": 1 } }, "required": ["name"] }
  ]
}
```

Older clients may fail to validate keywords beyond `type`, `properties` and `required`.